**I defined a `get_stock_price` tool and expected Claude to run it for me. Instead I got some JSON back. What now?**

With client tools in the Claude API, running the tool is your job. The model may return a `tool_use` content block that names the tool and supplies its input:

```json
{
  "type": "tool_use",
  "id": "toolu_01D7FLrfh4GYq7yT1ULFeyMV",
  "name": "get_stock_price",
  "input": {"ticker": "^GSPC"}
}
```

Run your `get_stock_price` function with `{"ticker": "^GSPC"}`. You can then optionally return the outcome to the model as a `tool_result` block in a subsequent `user` message:

```json
{
  "type": "tool_result",
  "tool_use_id": "toolu_01D7FLrfh4GYq7yT1ULFeyMV",
  "content": "259.75 USD"
}
```

The `tool_use_id` in the result carries the same value as the `id` of the `tool_use` block that it answers.